Four jobs on a Radix deal each have a skill of their own in Claude. Setting up a deal from property materials is handled by `create-deal-from-docs`. Measuring operating expenses against comparable deals falls to `expense-benchmark`. A 30/60/90-day forward view of occupancy comes from `occupancy-forecast`, and the differences between two rent rolls (a property's unit-by-unit lease records) come from `rent-roll-compare`. Together these make up the skill set of the Radix Underwriting plugin in the Claude marketplace.